A computer science student named Aiko assumed that a video library would call her handler functions directly the moment something happened, and she wonders why her Windows program has to do anything to receive them. The Zoom plugin for Claude explains in its Windows troubleshooting guide that the Zoom Video SDK dispatches callbacks through Windows messaging, in five steps:

1. An SDK event occurs, such as a user joining or video starting.
2. The SDK posts a message to the thread's message queue.
3. The app's message loop calls `PeekMessage` or `GetMessage`.
4. The message is dispatched.
5. The callback fires.

Step 3 belongs to Aiko's code. Without a message loop it never happens, so the posted messages are never processed and the callbacks never fire.